# Version compatibility in MCP SEP-2106

SEP-2106 is a Standards Track enhancement proposal for the Model Context Protocol (MCP), created on 2026-01-06 and now in Final status. It loosens three parts of a tool to fit JSON Schema 2020-12: `inputSchema`, which describes the arguments, `outputSchema`, which describes the result, and `structuredContent`, the result field that carries the JSON value. The proposal calls itself backward compatible at the wire format, and it adds that the details depend on which side of a connection is older.

"New" below means updated for SEP-2106, and "old" means written before it.

| Pairing | Outcome |
| - | - |
| New client, new server | Fully compatible |
| New client, old server | Fully compatible, since object-only schemas are still valid |
| Old client, old server | Unchanged |
| Old client, new server | Compatible only when `structuredContent` is an object |

Only the last row carries risk. A client built against the earlier wire format may refuse `structuredContent` that is an array or a primitive such as `42`. It may also fail to validate an `inputSchema` that uses keywords other than `type`, `properties` and `required`, which includes composition keywords like `oneOf` and `anyOf`. A server that adopts either freedom therefore cannot count on an old client accepting it.

An existing server that adopts neither has nothing to do. It needs no migration to keep behaving as it did, and old clients go on working against servers that return only objects.

As a Final SEP, the proposal is a historical record of the accepted design. Later protocol changes do not appear in it, and the current MCP specification and its changelog hold the authoritative requirements.